Fifty dollars approved for latency experiments on a Claude API application might show that a paid lever shortens the wait. That finding does not put the lever into the code. It is offered with its price, because money for testing does not authorize a higher cost on every later task. Absent an explicit figure or a statement that speed matters at any price, no extra cost is allowed. The setting that would let the paid change in is a cost limit per task.